**Clicking in the Claude browser toolset: five actions**

Selecting a line or paragraph is the typical result of a triple left-click, one of five kinds of click in the browser toolset of the Claude Messages API. The others are a double left-click and clicks with the left, right or middle button. All five can be aimed at either a coordinate in the viewport or an element reference. Their action names are `triple_click`, `double_click`, `left_click`, `right_click` and `middle_click`.